`time_bucket_width`, when set to `1d`, splits a Usage and Cost Analytics API report by project or project tag into separate rows for each day. These groupings are in beta for Claude Enterprise organizations with access to project tags. The Java and PHP SDKs name the parameter `timeBucketWidth`, while C# and Go use `TimeBucketWidth`. In Python:

```python
client = anthropic.Anthropic()

rows = client.beta.organization.analytics.cost.list(
    starting_at="2026-11-01T00:00:00Z",
    ending_at="2026-12-01T00:00:00Z",
    group_by=["claude_project_id", "tags.claude_project[cost_code]"],
    time_bucket_width="1d",
    limit=1000,
)
```